Verified integrity and limited blast radius are two requirements that Anthropic's Zero Trust for AI agents guide places on defensive agents, the agents that carry out automated security response. Under the first, these agents should run in hardened environments with strong integrity verification, since attackers who compromise them gain powerful capabilities. Under the second, even trusted defensive systems should operate with least privilege, and automated response capabilities should be scoped to specific actions with clear boundaries.